**Getting a pre-registered OAuth connector to Claude Code in Claude for Government**

Members who work in the Claude Code command-line tool never receive a Claude for Government connector that carries a tenant ID, a value entered for single-tenant Microsoft Entra apps. For other MCP server connectors on **OAuth (pre-registered app)**, two steps prepare the command-line tool. First, the administrator adds `http://localhost:PORT/callback` to the app's registration, using the port already registered for Claude Desktop; with port 53280 that is `http://localhost:53280/callback`. Second, that port number goes into the wizard's **Callback port** field.